Ten Standard seats at $20 USD and four Premium seats at $100 USD add up to $600 USD, yet a group with that mix would receive $500 USD in Claude API credits for the month. A smaller group with three Standard and two Premium seats gets its full $260 USD, rising to $360 USD the month after it adds a Premium seat. Both outcomes follow from the pooled credit on Claude Team plans: one shared balance, a $500 USD cap, and a seat count taken at the start of each billing month, the first month included.